**Q: Am I right that Anthropic's original test impact analysis service couldn't be scaled out because it was one process?**

That's right. The first version (v0) of Anthropic's test impact analysis service, which chooses the tests that run on each change, ran entirely as a single process. Sachin Malhotra explained the reason in his September 2026 article: the service kept a running history for each test, and that meant a single writer needed to apply the results. This design prevented the team from sharding the service horizontally. The team later saw that one writer per package was enough to order results correctly, and it eventually redesigned the service around stateless workers.